**Reading which parts of a session an update changed**

For the agent, title and budget of a beta Managed Agents session on Amazon Bedrock, presence in the `session.updated` event signals a change. A renamed session brings a `title` field. A set or replaced budget brings a `budget` object, while a removed budget shows up as `"budget": null`; a missing key means the budget stayed as it was. Changes to tools or mcp_servers bring the full materialised agent configuration, so a client can take it whole instead of merging differences. That snapshot is the `agent` field.